# Connectors and plugins in Claude for Government

Tenant administrators and organization owners in Claude for Government have two ways to extend what Claude does for the members they manage. Both are found under **Settings > Config** in the admin portal: connectors are added on the **Connectors** card, and plugins and skills are added on the **Plugins** card.

A connector gives Claude access to another service. A search tool that an agency runs is a typical case. A plugin is a package that changes how Claude works. It can add skills, slash commands and sub-agents. It can also declare MCP servers of its own, and it can carry hooks.

A hook is something the plugin's author sets to run automatically at a defined point during a session. One example is a command that runs when a session starts. The hooks of a plugin run on the member's machine, so an administrator who distributes a plugin with hooks is distributing something that executes on members' devices.

The **Plugins** card accepts a single file, with either a `.zip` or a `.skill` extension. That file can be any of three things:

1. One skill.
2. One plugin package.
3. A marketplace archive, which holds several plugins. The downloaded ZIP of a repository that publishes a set of plugins is an example.

Skills have no card of their own. An organization owner who wants to give members access to the agency's search tool goes to the **Connectors** card, and one who wants to give them a writing skill or a set of slash commands goes to the **Plugins** card.